**Launching the job and checking where it stands**

For a theatre's rehearsal-scheduling tool, the assistant and its cloud workspace are both ready. What remains is to kick off a piece of work and record something the stage manager's screen can display.

In Claude Managed Agents that step is creating a session, which ties an existing agent to an existing environment. The Python pattern looks like this:

```python
session = client.beta.sessions.create(
    agent={"type": "agent", "id": agent.id, "version": agent.version},
    environment_id=environment.id,
    async_tools={"type": "enabled"},
)
print(session.id, session.status)
```

The `agent` value names the agent's ID and version, `environment_id` carries the environment's ID, and `async_tools` is set to `{"type": "enabled"}`. Once the call returns, `session.id` identifies the run and `session.status` reports its state. The agent must have been created beforehand with `client.beta.agents.create`.